ASAPP, a company that builds AI for contact centers, came to Claude after running into limitations with its initial foundational AI provider. Anthropic's case study explains that using that provider's models required complex processes: ASAPP had to identify and remove sensitive information before sending requests over the public internet, and then reinsert that information into the responses that came back.